The Zoho CRM MCP server in the Claude marketplace provides six tools for changing records: Create_Records, Update_Record, Update_Records, Upsert_Records, Delete_Record and Delete_Records. Update and delete each come with a singular and a plural tool name. Create and upsert are listed only in the plural, as Create_Records and Upsert_Records.